A vintage guitar arrived at a buyer's door with a cracked neck, and Owen, the dealer who shipped it, now has to sort out coverage, report the damage, and keep up with the back-and-forth that follows. He would like to handle it all in one place.

The EasyPost plugin for Claude includes tools for this part of shipping. For coverage there are `insure_shipment` and `insurances`. For claims there are `claims`, `create_claim`, and `cancel_claim`, along with `create_claim_message` and `list_claim_messages` for the correspondence. Refunds have `create_refund`. With his EasyPost account connected, Owen can ask Claude to check a claim or add insurance to his next guitar. Adding insurance charges the payment method on the account, and according to the listing, Claude shows the carrier, service, and price and asks him to confirm first.